After a merger, an operations engineer has roughly 200 group-level Plugin settings to clear. A colleague plans to run a separate script the same afternoon that makes other changes to the company's Plugins, and the two want to know whether their jobs will interfere.

Their jobs can interfere with each other. The Remove Plugin Installation Setting endpoint (`DELETE /v1/organizations/plugins/{plugin_id}/installation_settings/{target}`) in the Claude Enterprise Plugins API is limited to 60 requests per minute per organization. That allowance is shared among all Plugins API requests that create, change, or delete something, so the colleague's writes draw on the same 60. The engineer should pace the removals so that both scripts together stay within the limit, or the two should run at different times. Separately, installation-setting writes for any single Plugin should go out one at a time.